**Reaching several Bitmovin areas from one place**

A user who wants player, observability, encoding and ads from the Bitmovin platform available together in Claude, along with further areas, can get them through a single integration. That integration is the Bitmovin connector, which joins the Bitmovin platform to Claude. Its page in the Claude marketplace sits at claude.com/marketplace/plugins/bitmovin-connector and carries an "Add to Claude" button.